**Q: Does the Claude in Chrome side panel need the desktop app or not? I've heard both.**

Both answers are partly right, because it depends on what Claude is doing. Opening the side panel starts a Claude Cowork session, and there Claude can read the tab you're on without the Claude Desktop app. Having Claude drive a browser as part of a Cowork task is different: that still needs the desktop app open.

So asking about the page in front of you works without Claude Desktop, while a task in which Claude operates the browser does not. The side panel is available on all paid plans. On Enterprise plans, an owner needs to enable Claude in Chrome and Cowork in the cloud.